**Delivering the Claude Desktop on 3P configuration for an offline Linux install**

The configuration for Claude Desktop on third-party (3P) should reach Linux devices before the offline package is installed. To stop the app from contacting Anthropic, the configuration also needs the keys that turn off connections to Anthropic. Administrators who use the in-app configuration window change those settings in the window first and export the file afterward. The order matters because the app can ignore the settings in an exported file that someone edited.